**Reference card: one workspace ID, four places to look it up**

Claude API responses return three identifying headers together: `request-id`, `anthropic-organization-id` and `anthropic-workspace-id`. The third holds an ID with the `wrkspc_` prefix, such as `wrkspc_01JwQvzr7rXLA5AGx3HKfFUJ`. It names the workspace, a grouping of API usage inside an organization, to which the request's API key or access token resolved. The default workspace is reported in the same way.

| Question | Where to take the ID | What to check |
| --- | --- | --- |
| Which usage and cost rows cover this workspace? | Usage and Cost Analytics API | The `workspace_id` field, which has the same ID for the default workspace too |
| Which keys are scoped to this workspace? | Developer API keys in the Admin API | The `scope` field, which holds the ID of the key's workspace, the default workspace included |
| Is this the default workspace? | Get Workspace endpoint, called with an Admin API key | The default workspace returns `"name": "Default"` |
| Where are the request's resources? | Workspaces page in the Claude Console | The name that matches the ID |

The first row rests on the header's meaning: the ID confirms whose usage, cost and rate limits the request counted toward.

The last row takes a second step. After finding the name at `platform.claude.com/settings/workspaces`, select it in the workspace picker on a Console page such as Files. Sessions, files, message batches and skills can be found this way.